**Q: `claude --version` prints fine, but I want a deeper health check on my Claude Code setup, ideally without opening a session or changing anything. Is there one?**

Yes, run this in your shell:

```bash
claude doctor
```

The `claude doctor` command checks your Claude Code installation and configuration in more detail than `claude --version` does. Its diagnostics are read-only, and it prints them without starting a session. The output covers install health, validation errors in your settings files, and any warnings along with suggested fixes. It also shows the result of the last update attempt that Claude Code recorded, which makes it the place to look when you suspect that an auto-update failed.